A marketing agency found a third-party MCP server that schedules social media posts, run by a vendor nobody at the agency knows. A developer wants to add it to the agency's self-hosted Claude Managed Agents server so that a campaign agent gets an OAuth access token for it automatically.

That automatic token comes from workload authorization grants (beta), in which the server signs a JWT for the agent and trades it at an authorization server. The vendor matters here. An MCP server can use or pass on each token that it receives. It can also write a token into a tool result, and tool results join the session history, so the token would end up there.

The rule for operators is to list only MCP servers whose operator they trust. The agency should settle whether it trusts this vendor before putting the server's URL in its settings file.